**Decision guide: Claude or Claude Managed Agents for a seller's routine agents**

These questions follow the experience that Shahboz Ibragimov, a sales rep on Anthropic's Japan team, reported in October 2026 after moving his agents to Claude Managed Agents (beta).

**Are you just beginning?** Ibragimov suggests starting in Claude. His entire fleet first ran there on three pieces: a skill for each agent with the instructions for one job, a scheduled task for each skill, and a shared folder on his laptop that every skill wrote its learnings back into.

**Do you have more agents than you can comfortably keep track of?** That is the point at which he recommends moving them to Managed Agents.

**Should runs happen while your laptop is closed or offline?** On Managed Agents the schedule belongs to the agent's deployment, and his agents run regardless of his laptop's state. Cadence and timezone are set in the Console next to the deployed agent's instructions and tools, with no cron jobs on the side.

**Do you need to edit an agent that is already running on a schedule?** Scheduled runs stay on the deployed version while a change is being tried out, so an unfinished edit does not reach the next run. When a run goes wrong, the Console shows each step the agent took.

**Is a lack of development experience holding you back?** Ibragimov had assumed the product was meant for developers who could build and maintain infrastructure. He found otherwise: he described each agent's job in plain language, Claude wrote a few short setup scripts, and he ran them from the terminal on his laptop. He reported no infrastructure to look after since. For anyone starting from scratch, the Console has a quickstart with ready-made agent templates.